A developer working in Claude Code has finished an RFC on replacing a job queue. She would like to see how an outsider understands it, without copying text into another window and running the test herself.

Anthropic's doc-coauthoring skill, from the anthropics/skills GitHub repository, covers this in Reader Testing, the stage where a fresh Claude instance called Reader Claude tries the document. When sub-agents are available, as in Claude Code, the skill has Claude perform the testing directly without user involvement. Claude first generates 5-10 questions that readers would realistically ask. For each question, it invokes a sub-agent with just the document content and that question, so the fresh instance has no context from the authoring conversation. Claude then summarizes what Reader Claude got right or wrong for each question, which gives the developer a question-by-question account of how her RFC reads.